**Q: I started a Confluence format conversion and got back an `asyncId`. What now?**

Poll for the result with the v1 endpoint below, using the ID returned by the conversion request:

```
GET /rest/api/contentbody/convert/async/{id}
```

The response's `status` is one of `WORKING`, `QUEUED`, `RERUNNING`, `COMPLETED` or `FAILED`. Once it reads `COMPLETED`, the converted body is in `value`.

The API reference in the confluence plugin of Anthropic's claude-tag-plugins repository gives two instructions for the polling code: bound the loop so that it cannot run indefinitely, and stop on `FAILED`, when the `error` field says why the conversion failed. It also notes that Confluence Cloud caches results for about 5 minutes.